EFS availability narrows for organizations that hold a Business Associate Agreement (BAA) with Anthropic. Enterprise Frontier Safeguards, the beta that gives eligible organizations Zero Data Retention on Claude's most capable models, is not currently available to them on two platforms. One is Amazon Bedrock, and the other is Claude Models on Google Cloud (Google managed).